Running a session involves more than taking work items, so a self-hosted sandbox worker on Claude Models on Google Cloud (Anthropic managed) depends on several Google Cloud IAM permissions. Reading the session and its events relies on `sessions.get`. Returning tool results relies on `sessions.update`, and fetching the agent's skills relies on `skills.get`. These three are examples, not a complete list, and they are required on top of `environments.processWork`.